`/legal-clinic:cold-start-interview` and `/legal-clinic:build-guide` are the two professor setup commands in the legal-clinic plugin of Anthropic's Claude for Legal repository (anthropics/claude-for-legal). The cold-start interview, the first thing to run in any Claude for Legal plugin, captures the clinic's practice areas, its jurisdiction and the professor's supervision style. The build-guide command produces a professor's guide for a practice area, covering intake, pedagogy posture and review gates.